**Rate Limits and Daily Caps in the Zoom REST API**

The Zoom plugin for Claude, kept under `partner-built/zoom-plugin` in the `anthropics/knowledge-work-plugins` repository, includes a reference skill named `build-zoom-rest-api-app`. Its account of Zoom's limits has several layers.

The first layer is the per-second rate limit. According to the skill, these limits are per-account and shared across all apps. They depend on the plan and on which of three categories, Light, Medium or Heavy, a request falls into:

| Plan | Light | Medium | Heavy |
|---|---|---|---|
| Free | 4/sec | 2/sec | 1/sec |
| Pro | 30/sec | 20/sec | 10/sec |
| Business+ | 80/sec | 60/sec | 40/sec |

The table is not the whole picture. The skill warns against assuming a single global rule, because limits can vary by endpoint and may be enforced at the account, app or user level. It advises treating quotas as potentially shared across the account, implementing backoff, and monitoring rate-limit response headers such as `X-RateLimit-Remaining`.

A second layer is a daily cap: each user can make 100 meeting creates or updates per day. The skill calls this a hard per-user limit that is not related to the rate limits, and for bulk operations it recommends distributing the work across host users.

A third layer concerns one product. Zoom Phone has separate rate limits, so the skill's reading path for a Zoom Phone integration pairs the Phone endpoint reference (`references/phone.md`) with the rate limiting strategy document (`concepts/rate-limiting-strategy.md`).